**So once Claude Security finds a bug, it just patches my code automatically?**

No. In Anthropic's Claude Security, every patch needs a person to review and approve it, so the team keeps control of remediation. For each finding you see the vulnerability, an explanation of why it matters, and a recommended patch. The suggested fixes are meant to keep your code's existing structure and style. Anthropic also gives an explicit warning: Claude can make mistakes, so you should always review a proposed patch before applying it, and this matters especially for critical systems.